**Usage limits and the wrap-up allowance in Claude Code**

Individual Claude Pro, Max, and Ultra subscriptions limit usage over two time spans. Pro and Max plans have a five-hour session limit and a weekly limit. Ultra plans have a weekly limit, and verified Ultra accounts have no five-hour session limit. Max and Ultra also have a separate weekly limit for Fable.

These limits are shared between Claude and Claude Code, Anthropic's coding tool for the terminal and supported IDEs. All activity in either tool counts against the same limits. Warning messages appear as a subscriber approaches any of them, and the `/status` command in Claude Code reports the remaining allocation.

A five-hour session limit can arrive while Claude Code is partway through a response. In that case, Claude Code may keep working briefly to finish the step in progress instead of stopping mid-step, and it displays "Usage limit reached · wrapping up". This extra room is called the wrap-up allowance. It is small and capped, and the usage it consumes counts toward the weekly limit. Only a response already in progress qualifies; a new message sent after the limit does not.

How often the allowance applies depends on the plan:

| Plan | Wrap-up allowance |
|---|---|
| Pro | Up to once per weekly usage period |
| Max | Can apply each time a five-hour session limit is reached, within the weekly limit |
| Verified Ultra | Doesn't apply, because there is no five-hour limit |
| Ultra with a temporary limit | Same as Max until the limit is removed |

The allowance is rolling out gradually, so a given account may not have it yet.